**Where `file_not_found` is a valid error code**

Among the code execution result errors in Claude's beta Messages API, `file_not_found` is accepted by the text editor variant. It joins four other codes there: `execution_time_exceeded`, `too_many_requests`, `unavailable` and `invalid_tool_input`. An `error_message` string can be added, set to null, or left out. Neither `code_execution_tool_result_error` nor `bash_code_execution_tool_result_error` lists that code or that field. The object that has both is `text_editor_code_execution_tool_result_error`.